**I expected `created_by` in the Claude project usage response to be a plain email string, but my script broke on it. What is it really?**

It is a user object, or null. In Get Chat Project Usage (`GET /v1/organizations/analytics/apps/chat/projects` in the Claude API), it describes who created the project:

```json
{
  "created_by": {
    "id": "id",
    "email_address": "email_address",
    "type": "user"
  }
}
```

`id` is a tagged identifier such as `user_...`, the email lives in `email_address`, and `type` is always `"user"`. Expect null in two cases: the project was deleted before attribution was recorded, or the creator's account no longer exists. The endpoint needs a Claude Enterprise plan and a `read:analytics` key.